Henrik's orchestration tool throws an "unknown message" error after some interrupts. After others it sees an empty list, declares the session idle, and then watches more work run.

Both bugs come from over-trusting the TypeScript Agent SDK's interrupt receipt, `SDKControlInterruptResponse` (Claude Code v2.1.205 or later). Its `still_queued` list of pending message UUIDs has three caveats, which apply equally to the optional `cancelled` list:

* Only messages enqueued with a UUID appear, so an empty array doesn't mean nothing else will run.
* Only main-thread messages are listed. Messages addressed to a subagent are out of scope.
* UUIDs the client never sent can appear, such as session-scoped scheduled task triggers.

Henrik filters the list down to UUIDs his tool recognizes, ignores the others instead of raising an error, and no longer treats an empty array as a sign of idleness.